# How to share Claude Code settings with a team and keep your own exceptions

A Claude Code project can hold two JSON settings files in its `.claude` folder. `.claude/settings.json` is the shared file, and `.claude/settings.local.json` is the personal one.

**1. Commit the shared file.** Put the team's permissions, hooks, and plugin settings in `.claude/settings.json` and commit it. Everyone who clones the repository receives the same configuration.

```json
{
  "model": "claude-sonnet-5",
  "permissions": {
    "allow": ["Bash(npm run lint)"]
  }
}
```

**2. Tell teammates where to launch.** Claude Code looks for the shared file in the session's primary working directory. If the file is committed at the repository root, each person has to start Claude Code at the root for it to be used.

**3. Expect a trust step.** Part of what you commit stays inactive until each teammate trusts the folder, a step called workspace trust. A few keys never take effect from a repository file at all.

**4. Put personal exceptions in the local file.** Claude Code applies `.claude/settings.local.json` on top of the committed file, so an override needs no commit. A developer who wants Opus instead of the team's `claude-sonnet-5` writes this, and only that developer's sessions change:

```json
{
  "model": "claude-opus-5-5"
}
```

**5. Leave the local file untracked.** An `allow` rule is a permission rule that lets Claude Code perform an action without asking. The `allow` rules in the local file skip workspace trust, because the file belongs to you and not to the repository. That holds only while git doesn't track the file. Once it is tracked, it goes through the same trust step as the shared file.